**Q: Checking my understanding before I add the Baremetrics plugin to Claude: subscriptions, plans and charges each come with a list tool and a get tool, and none of them writes anything back. Correct?**

Yes, that is correct. The Baremetrics plugin in the Claude marketplace has a matching pair for each of the three. Subscriptions have `list_subscriptions` and `get_subscription`, plans have `list_plans` and `get_plan`, and charges have `list_charges` and `get_charge`. In each pair the list tool takes the plural noun and the get tool takes the singular. All six are read-only, like the rest of the plugin, so Claude can view this Baremetrics data but cannot modify a subscription, plan or charge through these tools.